`Anthropic.Foundry` 0.7.0 was released on 2026-06-09 as an update to the Foundry package of the Anthropic C# SDK. It added API support for two models, `claude-mythos-5` and `claude-fable-5`. Together with those models, the release brought support for server-side fallbacks on refusal, meaning fallbacks handled on the server when a request is refused.